Turning off the address check is the wrong response when a Claude Enterprise MCP tunnel's proxy objects to an MCP server's IP address. Leave IP validation enabled and find out where the hostname points. On Helm, look it up from a pod inside the cluster; the proxy's host is the other place to run the lookup, for example `dig +short docs-mcp.example.corp`. Once you know the resolved address is legitimate, and only then, allow another address range. These steps answer the proxy log message `IP validation failed`.